The effort level is a setting in Claude's model menu that determines how deeply Claude reasons. It is worth raising for multi-document financial analysis. Biotech due diligence with Claude Opus 5.5 is one such task, since it asks the model to work across a 10-K, a 10-Q, a proxy, a clinical trial protocol and patent filings and to reason through the dependencies among them.